**Long Word sessions with Claude and the risk of running out of context**

A lengthy session, such as questioning a contract, editing clauses, and then working through comments, could run out of context. To avoid that, a longer conversation gets compacted into a new one automatically, letting one conversation last through the whole workflow. The mechanism is named auto-compaction, and it is built into Claude for Word, the Claude add-in for Microsoft Word available on Pro, Max, Team, and Enterprise plans.